**From credential prompt to `platformKeys`**

Asking a user for exchange credentials and then submitting them to Tres Finance takes four pieces of information per field. The label shown to the user comes from `description`, and the kind of input is decided by `type`. The field's own key is `name`, while the key used to build the `platformKeys` credentials value, such as `platform_keys.api_key`, is `mapping`. The tres-wallets-upload skill of the TRES Finance plugin for Claude Code gets all four from the `exchangeRequiredFields` query:

```graphql
exchangeRequiredFields {
  requiredFields(exchangeName: "<exchange_id_lowercase>") {
    name type description mapping
  }
}
```